`"role": "system"` on an entry of the Claude API `messages` list marks that entry as a mid-conversation system message, and on models that support the feature it carries operator authority. Two uses are typical. The first is a mode switch, for instance "Terse mode enabled - keep responses under 40 words." The second is injected state, meaning information that the application supplies while the conversation is under way. Models lacking support return a 400 with the text `role 'system' is not supported on this model`.

```python
{"role": "system", "content": "Terse mode enabled - keep responses under 40 words."}
```